**Testing malformed input and unusual requests**

A malformed file, a request that is out of the ordinary, or a task where a skill's instructions could be read in more than one way all probe a boundary condition. Authors evaluating an Agent Skill are advised to write a minimum of one test prompt of this kind. These are the edge cases of the eval set, the collection of test cases run as structured evaluations of the skill.